After a mobile app release, an engineering manager gathers her team to look back on what went well and what went badly. These meetings usually end with a pile of unsorted comments, and she spends the evening clustering them and working out follow-ups for each person.

A meeting like this is called a retro, and Claude Whiteboards supports it. The feature, announced in beta on Anthropic's Claude changelog on November 10, 2026, gives a team and Claude one shared board.

In a retro, everyone adds their notes to the board. Claude can then group those notes by theme and draft each person's action items. That covers the two chores the manager normally does by hand: sorting comments into clusters and writing a first version of who should do what next.